The page titled "Model IDs and versioning" explains three things about naming Claude models on Claude Platform: how model IDs work, how aliases work, and how pinned snapshots work. It lives at https://platform.claude.com/docs/en/about-claude/models/model-ids-and-versions. A model ID is the string that identifies a model on a given platform. Claude Opus 5, for instance, is `claude-opus-5` on the Claude API and `anthropic.claude-opus-5` on Amazon Bedrock.